After correcting one revenue number in a target company's workbook, a diligence analyst notices that gross profit and the cash figures did not move, because someone had typed them in by hand. Workbooks built with the datapack-builder skill, part of the investment-banking plugin in Anthropic's financial-services repository, are meant to avoid this. The skill requires all subtotals and totals to be formula-based and tells Claude to avoid hardcoding any calculated value, which it says ensures accuracy and allows dynamic updates. The statements are also connected to one another. The balance sheet links to the income statement where appropriate, and the cash flow links to both the income statement and the balance sheet. Claude additionally creates cross-tab references, formulas that point from one tab to another, for validation.